**Decision guide: year-end data in the tax-season-organizer skill when connectors are missing**

The tax-season-organizer skill in Anthropic's small-business plugin has a year-end path for contractor payments, which feeds 1099 preparation under US federal tax rules. Its connector query guide describes what Claude does when live data cannot be reached. The questions below follow that guidance.

**Is any connector unavailable?** If so, the guide's Desktop / CSV fallback applies. Claude asks the user to export files by hand: a profit and loss report (P&L) from the ledger in CSV form, PayPal's transaction history, and Stripe's payout report.

**Does the business keep its books in Xero?** For year-end work, Claude requests Xero's 1099 report. A Payable Invoice Summary by contact is the alternative export.

**Does it use Zoho Books instead?** The year-end export to request is the Payments Made report by vendor. This report matters even with Zoho Books connected, because the connector has no bill object and no vendor-payment list. A vendor paid through bills is therefore invisible to the skill through that connector.

**Do the uploaded columns carry the names Claude expects?** Column names differ from one export to another, so a file may not match the skill's expected list. When the headers do not match, the skill directs Claude to ask the user which column contains the payee name and which contains the amount.

The plugin does not provide tax advice, and its outputs should be reviewed by the user and, where appropriate, a qualified professional before use.